**How do I smoke-test a workload authorization grant in Claude Managed Agents?**

Run a session that references the vault holding your `wag` credential, the beta credential type that lets an agent call an MCP server under its own identity. Then do three things:

1. Send a message the agent can only satisfy with one of that MCP server's tools. When the tool call needs approval, confirm it.
2. Read the session's events and find an `agent.mcp_tool_result` event that contains the tool's output.
3. Where the MCP server offers logs or a dashboard, verify that the call is attributed to the agent you expected.

The second step shows that the call went through, and the third confirms which identity the server saw.